**Running Claude Code on a cloud provider with company sign-in**

An organization may want Claude Code inference served by Amazon Bedrock, Claude Platform on AWS, Google Cloud, or Microsoft Foundry while still having developers log in through SSO, limiting which models each group can use, and collecting OpenTelemetry Protocol (OTLP) telemetry. That combination comes from putting a service the organization hosts itself in the path from the Claude Code client to the model provider. Anthropic's service for this job is Claude apps gateway.